**Q: Our prompts are tuned for Sonnet 4.6 and Haiku 4.5. Does trying Claude Managed Agents force an upgrade to a version 5 model?**

It doesn't. Both `claude-sonnet-4-6` and `claude-haiku-4-5-20251001` are supported models for Claude Managed Agents (beta). The full set of version 4.x models is:

- Opus: `claude-opus-4-8`, `claude-opus-4-7`, `claude-opus-4-6`, `claude-opus-4-5-20251101`
- Sonnet: `claude-sonnet-4-6`
- Haiku: `claude-haiku-4-5-20251001`

`claude-mythos-preview` is supported as well. Two of these IDs, Opus 4.5 and Haiku 4.5, carry a date suffix, so copy them exactly. The model is part of the agent definition, together with the system prompt, tools, MCP servers and skills, so you choose it when you create the agent.